**Version was stored, but members can't use the skills**

After a failed upload to the Claude Platform Plugins API, I confirmed that my version exists. Still, nobody can use the plugin's skills in claude.ai. What did I miss?

**Answer:** Follow the procedure for `registration_pending`, the error for files that were stored without their skills being fully registered with claude.ai. Other upload failures can leave registration incomplete too, and no field shows it.

Rule out the version's content scan and the plugin's installation settings first. Then act on whether the plugin is pinned, which happens when someone sets `served_version_id`:

- **Not pinned:** upload the same files again as a version. This reruns registration and stores another identical version, and members can lose the plugin because of content scanning.
- **Pinned:** upload a new version, then set `served_version_id` to it.